**Claude asked "shall I drop the old table?" and then my job result went in**

*We gate destructive calls on a reply from the user. Claude ended its turn with that question, and the next `user` message held only the late result of an async backup job. Our gate opened.*

Close that gap. With async tools on the Claude Messages API, a slow call is first answered as `"running"`, and after Claude ends its turn the late result travels in a `user` message. Your application wrote that message and the person said nothing, so it must not count as the user's approval of a risky call.

The distinction matters because Claude's response to that message can call tools, or it can end the turn again. Have the gate check for an actual answer from the person before it runs the drop.